# Troubleshooting: notifications from an MCP server have stopped

**Applies to:** Model Context Protocol (MCP) specification version 2026-07-28, clients that use `subscriptions/listen` to receive a stream of server notifications.

**Symptom.** The client did not cancel its subscription, yet nothing more arrives.

**Possible causes.** Apart from client cancellation, a subscription ends in two ways. The server can tear it down, as it might during shutdown. The underlying transport can also close, through an HTTP timeout, a TCP disconnect, or the exit of the stdio process.

**Step 1: look for a response to the original request.** A server that ends a subscription on its own initiative SHOULD answer the long-lived `subscriptions/listen` request with a successful completion result and then close the stream. For a request sent with `"id": 1`, search the log for this message:

```json
{
  "jsonrpc": "2.0",
  "id": 1,
  "result": {
    "resultType": "complete",
    "_meta": {
      "io.modelcontextprotocol/subscriptionId": 1
    }
  }
}
```

Do not expect an explanation inside it. The result holds only the standard result fields and the subscription metadata, and its subscription ID equals the request's `id`.

**Step 2: interpret what you found.** When the response is present, the subscription closed cleanly. When the transport closed and no such response came first, the disconnect was unexpected, and the client MAY use that as its trigger to reconnect.

**Step 3: on stdio, check what happened after reconnecting.** A client that re-established a terminated stdio connection and still hears nothing may have skipped resubscribing. The server does not carry subscription state from one connection to the next, so the client MUST send `subscriptions/listen` again for its subscriptions to be re-established.